A warehouse planner wants a chart of units shipped per site, ordered by size, with the number printed beside every bar.

The comparison bar chart pattern in the data-visualization skill of the `data` plugin, in Anthropic's knowledge-work-plugins repository, does both. It sorts by value first for easy reading, then draws horizontal bars with `ax.barh`. For each bar it reads the length with `bar.get_width()` and uses `ax.text` to place a label at `width + 0.5`, just past the end, in the format `f'{width:,.0f}'`. The bar color comes from the skill's categorical palette.

```python
PALETTE_CATEGORICAL = ['#4C72B0', '#DD8452', '#55A868', '#C44E52', '#8172B3', '#937860']

fig, ax = plt.subplots(figsize=(10, 6))
df_sorted = df.sort_values('metric', ascending=True)

bars = ax.barh(df_sorted['category'], df_sorted['metric'], color=PALETTE_CATEGORICAL[0])

for bar in bars:
    width = bar.get_width()
    ax.text(width + 0.5, bar.get_y() + bar.get_height()/2,
            f'{width:,.0f}', ha='left', va='center', fontsize=10)
```